An appliance maker's support assistant runs on Claude, and its developer includes every product manual, plus frequently updated service notices, in each request. As the catalog grows, the bill climbs, answers arrive later, and some requests no longer fit.

These symptoms match the known drawbacks of putting large amounts of static and dynamic context into the prompt: high costs, slower responses, and running into context window limits. Here the manuals are the static context and the notices are the dynamic context.

Retrieval Augmented Generation (RAG) is the recommended technique for a Claude support chatbot in this position, and it can improve both performance and efficiency. With RAG, the application retrieves the information relevant to the current question and stops sending everything. A customer asking about a dishwasher gets the dishwasher material. A worked example is in the RAG recipe at https://platform.claude.com/cookbook/capabilities-retrieval-augmented-generation-guide.